# Pairing session: a closure as Anthropic PHP SDK middleware

**Ines:** I want this function to run around each HTTP request our Claude API client sends. Must it become a class?

```php
function (RequestInterface $request, \Closure $next, string $label = 'app'): ResponseInterface {
    return $next($request->withHeader('my-header', $label));
}
```

**Tomas:** No. The `middleware` request option in the Anthropic PHP SDK takes a callable of the request and `$next`, or an object implementing `Anthropic\Middleware` with a matching `handle()` method. Your trouble is `$label`. On every call the SDK puts the request's `Anthropic\RequestOptions` into the third position, so the function needs rewriting. Capture the label instead:

```php
use Anthropic\RequestOptions;
use Psr\Http\Message\RequestInterface;
use Psr\Http\Message\ResponseInterface;

$label = 'app';
$tagger = function (RequestInterface $request, \Closure $next, ?RequestOptions $options = null) use ($label): ResponseInterface {
    return $next($request->withHeader('my-header', $label));
};

$client = new Client(requestOptions: ['middleware' => [$tagger]]);
```

**Ines:** What does `$options` hold?

**Tomas:** The client-level options merged with those passed on the call. It is how you read something like `fallbackState`.

**Ines:** Could I change a value on it?

**Tomas:** Leave it alone. The other middleware and every retry of the request share that object, so it counts as read-only.

**Ines:** Later I'd like to log response bodies as well.

**Tomas:** Then rewind the body after reading, or return `$response->withBody(...)` with a new body, so the SDK can still decode it. For streaming responses, pass the body through untouched, since it has no way to be rewound.